**Problem set with solutions: arithmetic on Claude cost measurements**

The rates and results below come from Anthropic's "Optimizing for cost and intelligence" guide for Claude Platform. The workloads in problems 1 and 2 are hypothetical.

**Problem 1.** A job uses 3 million input tokens and 500,000 output tokens, with no prompt caching. Price it at the rates used for Claude Sonnet 5, then at those used for the Claude Sonnet 5.5 runs of September 24, 2026.

*Solution.* Both use $2 USD per million input tokens and $10 USD per million output tokens. The cost is $6 plus $5, or $11, in either case.

**Problem 2.** A task costs $3.00 on Claude Fable 5 at default effort, the setting that trades cost for intelligence. Apply the ranges that Anthropic measured on WideSearch, DeepWideSearch, BrowseComp and GDPval.

*Solution.* At `medium`, Claude Fable 5 matched the default's accuracy at about 70% to 87% of its cost, which gives about $2.10 to $2.61. At `low`, it gave up 1 to 3 points for a third to a half off the cost per task, which gives $1.50 to $2.00. These ranges describe those four benchmarks and need confirming on real tasks.

**Problem 3.** The WideSearch cost-concentration chart comes from its own experiment, separate from the 200-problem run: 20 problems, 3 runs each, on August 3 to 4, 2026, costed from per-request billing records. Total billing was $432.31 USD. One run, billed $10.91 USD, is excluded because its result has no cost recorded with it. How many runs remain, and what share of the billing is left out?

*Solution.* Of 60 runs, 59 remain. The excluded share is 10.91 ÷ 432.31, about 2.5%, which leaves $421.40 USD.